**I've edited channels in Zoom Team Chat with PATCH, so I expect editing a message is PATCH too. Correct?**

It isn't. The Zoom Team Chat API updates a message with PUT, under the operation ID `editMessage`. A single message lives at `/chat/users/{userId}/messages/{messageId}`, and three methods apply to that path:

| Method | Action | Operation ID |
|---|---|---|
| GET | Get a message | `getChatMessage` |
| PUT | Update a message | `editMessage` |
| DELETE | Delete a message | `deleteChatMessage` |

Your memory of channels is accurate, since a channel update such as `updateUserLevelChannel` does use PATCH, but message updates differ. These methods come from the Zoom plugin's `team-chat.md` inventory in anthropics/knowledge-work-plugins, with base URL `https://api.zoom.us/v2`.